# Mentoring conversation: how often does this call run?

Priya had drafted a service on Claude Platform that set up its agent and environment every time a customer opened a chat. She asked Tom, a senior colleague, to look it over.

**Tom:** How often does the agent's definition change?

**Priya:** When we deploy, and occasionally when I experiment.

**Tom:** That cadence points to the Anthropic CLI, `ant`. Work that happens once per deploy or ad hoc goes there: `ant apply`, `list`, `retrieve`, `archive` and `--debug`.

**Priya:** Where would the definitions live, if they leave the service code?

**Tom:** In the repository. Agents and environments are relatively static, so they are kept as files under `agents/` and `environments/`, with `claude-lock.json` in the repo as well. You sync them with one command, run manually or from CI:

```sh
ant apply
```

If something looks wrong, you inspect and debug it from a terminal.

**Priya:** What stays in the service?

**Tom:** Whatever runs on every task or every turn. Those calls belong to the SDK in application code: `sessions.create()`, `events.stream()` and `events.send()`.

**Priya:** So each chat gets its own session.

**Tom:** Yes, if a chat is your unit of work. Sessions are dynamic. Your application creates one for each task, streams its events, responds when a tool call arrives, and integrates all of it into the product.

Priya moved the agent and environment into files, added `ant apply` to the deploy pipeline, and left only session and event calls in the chat handler.